**What to confirm before adding your own key by API**

Before writing any Admin API request to add your own encryption key on Claude Platform, find out whether Anthropic has granted your organization approval for Access Transparency and whether the Compliance API is on. One more setting matters: the feature has to be turned on for your organization. That feature is the customer-managed encryption key, or CMEK, and these three checks are among its prerequisites.